Lucía owns her architecture firm's Claude organization. An engineer has prepared the firm's OAuth server to accept Claude's identity tokens and handed her two addresses to enter.

She needs a Claude Tag authorization server connection, which requires an organization Owner or an admin with full Claude Tag management permission. On the **Federated agent access** page, under **Claude Tag** in admin settings, she goes to **Authorization servers** and clicks **Connect an authorization server**.

In **Token endpoint**, she enters the full address starting with `https://`, such as `https://auth.example.com/oauth2/token`. In **Issuer URL**, she enters the server's issuer identifier, its `iss` value, such as `https://auth.example.com`. It must be an HTTPS URL on the same host as the token endpoint, and it becomes the token's audience. She leaves it empty only if the server requires the token endpoint URL as the audience. The card's **Audience** row shows which value will be sent.